**Making the Agent Proxy load its secrets file under systemd**

After `secrets.yaml` is installed at `/etc/agent-proxy/secrets.yaml` on a Linux VM, Claude Code's self-hosted Agent Proxy still has to be told the path. Running `sudo systemctl edit agent-proxy` opens a drop-in file for the proxy's systemd service, where the path is given under `[Service]`:

```ini
[Service]
Environment=SELF_HOSTED_AGENT_PROXY_SECRETS_FILE=/etc/agent-proxy/secrets.yaml
```

Follow this with `sudo systemctl restart agent-proxy`, and confirm promptly that the proxy came up, since it won't start if the file fails to parse. The environment variable carrying the path is `SELF_HOSTED_AGENT_PROXY_SECRETS_FILE`.